A platform administrator added `--max-turns` to a scheduled `claude -p` job to rein in a Claude Code mod that keeps prompting and spawning subagents. On one older build machine, the job still sails past the limit.

The installed version is the thing to check. Two behaviors arrived in different releases of Claude Code:

- From v2.1.299, a mod's prompts are refused once the run reaches its limit.
- From v2.1.304, turns of subagents that a mod spawns count toward `--max-turns`.

A machine between those two versions refuses the mod's prompts but doesn't count its subagents' turns toward `--max-turns`. The administrator can see what is installed from the shell:

```bash
claude --version
```

If the result is earlier than v2.1.304, the fix is to update Claude Code on that machine.